**I definitely stopped my servers, yet the self-hosted Claude Managed Agents upgrade log says `servers of another release are still running`. Why, and did it half-migrate my data?**

Your data is fine. That message means the migration was refused, and a refused migration leaves the database unchanged.

One explanation is an unclean shutdown. A server that didn't shut down cleanly still counts as running until 20 seconds have passed, so wait that long before trying again. It's also possible that a server was missed. Go back to the "Stop running work" step of the upgrade, repeat the upgrade from there, and confirm that every server stops this time.